**`GET /query`: running SOQL through the Salesforce REST API**

`GET /query` runs a statement in SOQL, Salesforce's query language, passed in the `q` parameter. According to the Salesforce reference in Anthropic's claude-tag-plugins repository, the response has this shape:

```
{totalSize, done, records[], nextRecordsUrl?}
```

Page size is tuned with the header `Sforce-Query-Options: batchSize=N`, where `N` ranges from 200 to 2000. The following page can be fetched with `GET /query/{queryLocator}`. Alternatively, a client issues a `GET` on the `nextRecordsUrl` value verbatim, which works because that value is a full path.